**I'm fairly new to Claude Code. I publish artifacts, and I'd prefer that it leave the comments on them alone entirely. Is there a switch?**

Set the environment variable `CLAUDE_CODE_ARTIFACT_COMMENTS` to `0`. That one value has two results. Claude Code stops watching for comments on an artifact, and the `Artifact` tool stops reading those comments and replying to them.

```bash
export CLAUDE_CODE_ARTIFACT_COMMENTS=0
claude
```

Check your version first, because the variable needs Claude Code v2.1.221 or later. It also does nothing in a setup where `CLAUDE_CODE_DISABLE_NONESSENTIAL_TRAFFIC` has already turned artifacts off.